# Decision guide: which web search and web fetch version to declare in the Claude Messages API

Web tools go in the `tools` array of a `POST /v1/messages` request with a dated `type` and an undated `name`. The type determines which optional fields you can set.

| Type | Name | `use_cache` | `response_inclusion` |
|---|---|---|---|
| `web_search_20260209` | `web_search` | no | no |
| `web_search_20260318` | `web_search` | no | yes |
| `web_fetch_20260209` | `web_fetch` | no | no |
| `web_fetch_20260309` | `web_fetch` | yes | no |
| `web_fetch_20260318` | `web_fetch` | yes | yes |

**You need fresh page content.** Pick `web_fetch_20260309` or `web_fetch_20260318`. Their boolean `use_cache`, when false, bypasses the cache and fetches fresh content. Reserve false for an explicit user request for fresh content or for rapidly changing sources.

**You want to control whether results consumed by code execution appear in the response.** Pick a `20260318` type, because `response_inclusion` exists on `web_search_20260318` and `web_fetch_20260318`.

**You need neither.** Any version in the table offers the shared fields. Both search types take `allowed_callers`, `allowed_domains`, `blocked_domains`, `cache_control`, `defer_loading`, `max_uses`, `strict` and `user_location`. The three fetch types take `allowed_callers`, `allowed_domains`, `blocked_domains`, `cache_control`, `citations`, `defer_loading`, `max_content_tokens`, `max_uses`, `strict` and `url_sources`.

The `allowed_callers` array does not help you choose, since every version in the table accepts the same four values: `"direct"`, `"code_execution_20250825"`, `"code_execution_20260120"` and `"code_execution_20260521"`.

A fetch tool for a fast-changing page such as a live scoreboard could be declared this way:

```json
{"type": "web_fetch_20260309", "name": "web_fetch", "use_cache": false}
```